**Deny permissions in localSettings as the home of former ignore patterns in Claude Code**

Someone looking through Claude Code's project config for old ignore patterns should check the deny permissions in the localSettings, because a migration moved them there. It took place in version 2.0.35, which shipped on November 6, 2025. The project config entry that was migrated carried the name `ignorePatterns`.